A freelance developer named Tomasz has connected several client tools to Claude.ai. His inbox is already crowded, so he wants to hear about official technical changes without receiving a message for everything else that happens.

The GitHub repository anthropics/claude-ai-mcp, the communication hub for Model Context Protocol (MCP) integration in Claude.ai, offers a low-noise option that delivers announcements only. Tomasz sets it up as follows:

1. He goes to the repository's Discussions.
2. He selects the Announcements category.
3. He opens any message in the list.
4. He clicks **Subscribe**.

It does not matter which message he opens, since any message in the Announcements list will do. After subscribing, he is notified of items such as protocol changes, breaking changes and security updates.